Skill 9, the Meta-Framework of the scientific-problem-selection skill in Anthropic's bio-research plugin, treats the first quarter as the point where planning turns into work on the project. It advises beginning execution with living documents, the planning files that are kept for ongoing use and updated over time. The decision tree gets an update every month, and the risk assessment gets a review every quarter. The researcher also logs adversities together with the responses to them.